**Inventory: three kinds of retained state in a Claude application**

An application that uses advisors (second models that the main model consults) and memory deals with state in up to three places. Each has its own handling rule.

| State | Feature | Where it appears |
|---|---|---|
| Advice, direct calls | Claude API advisor tool (beta) | `advisor_tool_result` blocks in the history |
| Advice, sessions | Claude Managed Agents advisor | Thread events on the session's event stream |
| Long-term notes | Claude API memory tool | Files in `/memories` |

**Advisor blocks in `messages`.** These can outlive the tool. If a later turn omits the advisor from `tools`, the model cannot call it, and the old blocks cause no error provided the `advisor-tool-2026-03-01` beta header is still sent. The request may still get a 400 for two reasons: an advisor call is pending, or the removal invalidates thinking blocks in the history where the history-editing check is enforced.

**Thread events.** A Claude Managed Agents advisor is enabled by giving the `advisor` member of the agent's `multiagent` block the value `{"type": "enabled", "model": ...}`. It is not a tool definition, it produces no `advisor_tool_result` blocks, and it lacks the `max_uses`, `max_tokens` and `caching` options.

**Memory files.** These let Claude store information in one conversation and retrieve it in another, because the files persist between sessions. API keys, passwords, tokens and other secrets never belong in them. Personally identifiable information (PII) calls for caution, and data privacy regulations (GDPR, CCPA) should be checked before user data is persisted.